`anthropic.Anthropic()` creates the Python SDK client from which a minimal strict tool use request to the Claude API is sent. The call names `claude-opus-5-6`, sets `max_tokens` to 1024, and includes `"strict": True` in the tool's dictionary so that the tool input follows `input_schema` when the stop reason is `tool_use`.

```python
client = anthropic.Anthropic()

response = client.messages.create(
    model="claude-opus-5-6",
    max_tokens=1024,
    messages=[{"role": "user", "content": "What's the weather like in San Francisco?"}],
    tools=[
        {
            "name": "get_weather",
            "description": "Get the current weather in a given location",
            "strict": True,
            "input_schema": {
                "type": "object",
                "properties": {"location": {"type": "string"}},
                "required": ["location"],
                "additionalProperties": False,
            },
        }
    ],
)
print(response.content)
```

The tool call appears in `response.content`.